**Q: So the notes on common student errors get their own highlighted box in the math plan, separate from the tier table? That's how I read the `k12-lesson-differentiation` skill.**

That reading is correct. The skill's math reference, in Anthropic's k12-teacher-skills repository, calls these notes the misconception watch and places them in one `callout` block, note style, directly after the Tier Design table.

Each entry pairs an error pattern with a prompt the teacher can use, in at most 2 sentences for each tier that needs one. The instruction about placement is firm: "Never bury these in the table or a paragraph." All tiers' misconception notes share that single callout.